A clinical data manager is designing forms for a new trial, and investigators keep asking to add extra questionnaires and lab values in case they prove interesting later. He needs a rule for deciding what stays.

The FDA clinical protocol template in the clinical-trial-protocol skill, part of Anthropic's anthropics/healthcare repository, offers one in Section 3 Objectives and Endpoints: "Data points collected in the study should support an objective or have a regulatory purpose." An objective here means the purpose for performing the study, in terms of the scientific question to be answered.

From that rule the template concludes that careful consideration should be given prospectively to the amount of data needed to support the study's objectives. He can ask of each proposed item which objective it supports or what regulatory purpose it serves, and settle the matter while the study is being planned.